# Design Note: Adding a Claude Feature to an Existing AWS Application

**Context.** Our project-tracking application already runs on AWS services. We want to add a feature that drafts weekly status summaries with one of Anthropic's Claude models.

**Proposal.** Build the feature on Amazon Bedrock, a fully managed service that offers foundation models (FMs), including Claude.

**Reasons**

*Familiar integration path.* Our engineers use AWS daily. Amazon Bedrock lets developers take generative AI capabilities and securely integrate and deploy them into applications through AWS services they are already familiar with, so the work builds on skills the team has.

*More than model access.* Alongside the models themselves, Amazon Bedrock comes with a broad range of capabilities for building generative AI applications with security, privacy, and responsible AI. We would be adopting a service meant for building applications, of which calling a model is one piece.

*No added infrastructure.* The team is small. Amazon Bedrock is serverless, so adopting it gives us no infrastructure to manage for this service.

**First step.** Before committing, we will assemble a set of past project updates and try Claude on them. Amazon Bedrock supports this directly, since users can experiment with Claude models there and evaluate them for the use case at hand. We will compare the drafted summaries with ones our project managers wrote and record the outcome in a follow-up note.